The **Workspaces** table on a Cyber Verification Program (CVP) tier's page in Claude Console shows what each workspace still needs. When a cell in a workspace's row says "Not set," "Not met," or "Allowed," an organization admin selects it and follows the fix. A workspace stays inactive until it meets the requirements. The page also gives a count of active workspaces, such as "1 of 2 workspaces active."